**Parallelization workflow**

Parallelization is one of three multi-LLM workflows in the Claude Cookbook notebook "Basic workflows" (December 19, 2024). It distributes independent subtasks across multiple LLM calls so that they are processed concurrently. The notebook's Python example is a stakeholder analysis: a single prompt is applied to several stakeholder groups, and the analysis of one group never needs the result for another. That independence is what makes the task a fit. The implementation is sample code for demonstrating the concept, not production code.